**Options after a circular-reference rejection**

*Asked tersely:* Got `Circular $ref detected`. Choices?

*Answer:* You have two. The Claude API raises this 400 when a tool with a reference cycle in its `input_schema` is opened to programmatic tool calling, the feature that lets Claude call tools from code execution (`code_execution_20260120` or later).

1. Make that tool direct-only, so the model calls it but Claude's code does not. Either drop `allowed_callers` from the definition or write:

```json
"allowed_callers": ["direct"]
```

2. Rewrite the schema so that the cycle is gone, which lets the tool be enabled for calls from code.

Picking the first route affects only the recursive tool. Every other tool in the same request can keep using programmatic calling.